"The AI investment firm," a guide from Anthropic, states a two-part outcome for using Claude in investor relations. The first part reads: "Questionnaires and data requests go out sooner, in consistent, sourced language." The second reads: "Teams produce decks and factsheets in-house." Anthropic gives this outcome after describing use cases for questionnaires, investor letters, decks and factsheets, meeting preparation and investor requests.